SEP-986 (created 2025-07-16, Final status) sets a length range for tool names in the Model Context Protocol (MCP): a name SHOULD be between 1 and 64 characters long, inclusive. A one-character name and a 64-character name both fall inside the range. The proposal describes this limit as generous enough for most use cases while still preventing abuse. Because SEP-986 is a historical record of the accepted design, the current MCP specification and changelog should be checked for the authoritative limit.